A developer at a small insurance brokerage has been asked to let support staff look at a web form together with a confused client. She has never worked with Zoom's developer products and doesn't want to read the whole documentation tree first.

The Zoom plugin, in the partner-built folder of Anthropic's knowledge-work-plugins GitHub repository, is a Claude plugin for planning, building and debugging Zoom integrations. Its cobrowse-sdk skill contains a guide titled "Get Started with Zoom Cobrowse SDK," found at `partner-built/zoom-plugin/skills/cobrowse-sdk/get-started.md`.

The guide takes her from credentials to a first cobrowse session. It sets up a customer-initiated session, which it calls the most common pattern. Its first steps are getting SDK credentials, generating JSON Web Tokens for authentication, and integrating the customer SDK into the website.